**Two organization cost report endpoints and their Rust methods**

Organization cost reports come from two endpoints, and anthropic-sdk-rust (Anthropic's Rust SDK) maps each one to a separate beta resource. `GET /v1/organizations/analytics/user_cost_report`, which yields `Page<BetaAnalyticsCostUsersItem>`, is reached with `client.beta().organization().analytics().user_cost_report().list(UserCostReportListParams)`. `GET /v1/organizations/analytics/cost_report`, which yields `Page<BetaAnalyticsCostReportTimeBucket>`, is reached with `client.beta().organization().analytics().cost_report().list(CostReportListParams)`. Listing is the only operation available on either resource.

```rust
// user_params: UserCostReportListParams, report_params: CostReportListParams
let user_items = client.beta().organization().analytics().user_cost_report().list(user_params).await;
let time_buckets = client.beta().organization().analytics().cost_report().list(report_params).await;
```